Which model received a prompt larger than 200k tokens decided, on March 13, 2026, whether a developer was relying on a beta. With Claude Sonnet 4.5 or Claude Sonnet 4, the long-context capability was still in beta. With Claude Sonnet 4.6 or Claude Opus 4.6, the request worked automatically, at standard pricing and without a beta header. The capability in question was the 1M token context window of the Claude API.